**On older Claude models I set `budget_tokens` to control reasoning. What's the approach for Claude Sonnet 5?**

What you remember is extended thinking, the manual mode on earlier models that is driven by `budget_tokens`. Claude Sonnet 5 uses adaptive thinking, in which the model itself decides how much to think. You don't have to switch it on, because adaptive thinking is enabled by default on Claude Sonnet 5. Your control over depth is the `effort` parameter, which steers how much thinking the model does. Where you once picked a token budget by hand, on Claude Sonnet 5 you choose an `effort` level and let the model work out the amount.